# How to Set Up Claude Cowork for ASC 606 Contract Extraction

These steps prepare Claude Cowork to pull revenue recognition (rev-rec) fields under ASC 606 from executed contracts into an intake sheet.

**1. Add the Finance plugin, if you can.** The plugin covers finance and accounting workflows from journal entries and reconciliation to financial statements and variance analysis, and it speeds up audit prep and month-end close. It ships with eight close-week skills, `/journal-entry` and seven others, already structured to read source documents and produce a structured accounting record. If your admin manages plugins and Finance is not available yet, skip this step, because the extraction prompt works without it.

**2. Connect your tools.** Add one connector for each tool you want Claude to use. You control permissions and access.

- **Ironclad** lets Claude read executed contracts straight from the contract lifecycle management system (CLM), including amendments and order forms.
- **NetSuite** lets Claude populate the rev-rec schedule and check what has already been booked for the customer.
- **Salesforce** is optional. It cross-checks deal terms against what the opportunity record says was sold.

**3. Set the working folder.** Drag the executed PDFs, your rev-rec intake template and your accounting policy memo into a single folder, then point Claude at it. A week's folder might look like this:

```
Revenue / Intake / 2026-W17
  Northwind-MSA-executed.pdf
  Helio-order-form-3.pdf
  revrec-intake-template.xlsx
  asc606-policy.md
```

**4. Know where to find the results.** After you run the extraction prompt, Claude reads each contract and saves the populated intake sheet and the exception list into that same folder.